**I've never used Devin. If I ask it to fix a bug, how would I know it actually worked without reading every line?**

Cognition CEO Scott Wu described the experience in a Q&A with Anthropic. He said that after fixing a bug, Devin sends the PR (pull request) together with a screen video recording, telling the user that it clicked through itself to make sure the fix works now. Wu tied this to the whole idea behind Devin: getting the human to a point of operating in terms of higher-level decisions and trade-offs, without having to think about every single little detail in the code.